Dollars are easy to find for the operator of a home-repair quoting service: the organization's Claude usage and cost reports show what was spent. He wants the cost of one finished quote, and he keeps searching the reports for a count of quotes.

The count is not there. For a Claude API cost-per-task baseline, the usage and cost reports supply the dollar side for free, but the denominator, the number of completed tasks, must come from the developer or from the application's own logs. Here the operator counts finished quotes in the service's logs and divides the reported spend by that number. If the service also runs a different workload, such as a nightly job on the same key, the figure is worked out for each workload separately, since cost per task means nothing when blended across traffic classes.